# The Manager and the Delegate in a Native Zoom Video SDK App

The Zoom Video SDK for Windows is native C++ and is contained in videosdk.dll. A Win32 application written in C++ therefore uses it directly, with no wrapper. A C# WinForms application is in a different position: it requires a C++/CLI bridge, a layer between the C# code and the native library, to reach the SDK at all.

For the direct case, the Zoom plugin in the anthropics/knowledge-work-plugins repository presents a Win32 pattern built from two classes. The first, `ZoomSDKManager`, is a native C++ class. It privately holds three pointers, to the SDK object, the session and the delegate, and it exposes the operations that the interface calls.

```cpp
class ZoomSDKManager {
private:
    IZoomVideoSDK* m_pZoomSDK;
    IZoomVideoSDKSession* m_pSession;
    CustomZoomDelegate* m_pDelegate;

public:
    bool Initialize();
    bool JoinSession(const std::string& name, const std::string& token, ...);
    bool StartVideo();
    bool StartVideoPreview(HWND hwnd);
    bool SubscribeRemoteVideo(HWND hwnd, const std::string& userId);
};
```

The last two methods accept an `HWND`, a window handle that identifies where video will be rendered.

Events travel the other way through the second class, the delegate. It derives from `IZoomVideoSDKDelegate` and must implement every callback, of which there are 80+. The excerpt below shows two of them.

```cpp
class CustomZoomDelegate : public IZoomVideoSDKDelegate {
private:
    ZoomSDKManager* m_pManager;

public:
    void onSessionJoin() override {
        m_pManager->OnSessionStatusChanged(SessionStatus::InSession, "Joined");
    }

    void onUserVideoStatusChanged(IZoomVideoSDKVideoHelper* helper,
                                  IVideoSDKVector<IZoomVideoSDKUser*>* userList) override {
        // Handle video status changes
    }

    // ... implement all 80+ callbacks
};
```

Each class keeps a pointer to the other. In `onSessionJoin()`, the delegate uses its `m_pManager` pointer to report the in-session status to the manager.